If an eval runner reruns each failing case and reports the later success, should that case count as passed? When hill-climbing a Claude-powered app, the answer is no unless the developer decides otherwise; needing a retry to pass means the case is marked failed. `/claude-api hillclimb` describes this default as scoring strict per attempt, and it applies to any eval runner that retries failures.